Rubric O5, which Anthropic's `k12-lesson-differentiation` skill summarizes as UDL (Universal Design for Learning) across all tiers, shapes what goes on every math worksheet. The skill's math reference requires the Below, At and Above worksheets each to contain four elements: a vocabulary glossary, sentence frames, the "If you finish early" anchor task and an open-ended reflective prompt. All four come from the `shared` data, the content common to every tier, which makes them identical across tiers by construction.